The team behind a scholarship finder never wrote any rule about which sites its agent may open. They reasoned that Anthropic's servers would surely reject a bad address before it reached their browser.

No such filter exists. The Claude API doesn't filter the URLs Claude opens, and the browser toolset in the Python and TypeScript SDKs (in beta) checks no URL when it has been given no URL policy.

The fix is to write a URL policy, a function that the SDK calls before each `navigate` to a URL, and pass it as `url_policy` in Python or `urlPolicy` in TypeScript. It should refuse every URL that the scholarship search doesn't need. The policy covers only the URL in a `navigate` call, so clicked links and redirects still need request interception in the driver (the code that operates the browser) and egress rules on the container.